**Questions and answers on Anthropic's Claude analytics agent**

The answers follow the June 3, 2026 article "How Anthropic enables self-service data analytics with Claude," written by members of Anthropic's Data Science and Data Engineering team.

*When is the main warehouse skill meant to be invoked?*
Its frontmatter holds `name`, `version` and `description` fields, and the description sets the condition. In the published skeleton it reads:

```
description: "IF the user asks to query [the company]'s data warehouse for any
  [list of business domains] question — THEN invoke this skill. DO NOT invoke
  for [adjacent engineering tasks] or questions with no data-warehouse component."
```

*Can another company copy that file as it stands?*
The team says the skeleton isn't meant to be copied verbatim. Internal specifics were replaced with bracketed placeholders.

*How does a domain owner fix a doc after a stakeholder corrects the agent?*
The path is to edit a markdown file, merge, and let the change auto-sync everywhere. The team keeps it deliberately boring so the owner doesn't spend too much time on it.

*What if the answer is wrong and nobody objects?*
That is the silent failure: a wrong answer that looks plausible and gets used. None of the team's online validation steps fully catches it, and in June 2026 the team had no robust solution yet. It mitigates the risk with explicit human sign-off on anything leadership-bound, a standing eval that sanity-checks each domain's top KPIs against the blessed dashboard daily, and the provenance footer, a note on every response giving source tier, data freshness and model owner.

*What should a reader do on seeing "raw table, freshness unknown" in that footer?*
Verify the answer before forwarding it upstream. The team describes the footer as one of its few mitigations for silent failures.